A vendor sells gym-scheduling software, and each customer chooses how its Microsoft Foundry deployment is hosted: on Azure or on Anthropic. The developer wants to offer only models that skip reasoning on class-time lookups, reason through staffing conflicts, and work under either choice.

Adaptive thinking gives that behavior, as Claude determines for each request whether to think and how much. Seven models support it through the Messages API on both Microsoft Foundry (hosted on Azure) and Microsoft Foundry (hosted on Anthropic):

- Claude Opus 5.5, Claude Opus 5, Claude Opus 4.8
- Claude Sonnet 5.6, Claude Sonnet 5.5, Claude Sonnet 5
- Claude Haiku 5.5

These seven are the whole Azure-hosted list, and the Anthropic-hosted list adds ten more. Restrict the model picker to the seven and set `thinking` to `{"type": "adaptive"}`.